One call to read a university's course catalog page produced a wall of text, and the scheduling app's developer silently chopped it. Claude received a partial page with no sign that anything was missing.

The browser use tool (`browser_toolset_20260801`) on the Claude API has a convention for this in its `read_page` member, which returns the accessibility tree as reference-tagged text. The executor, your code that runs the call, should cap the output at 50,000 characters and say in the text that it did so. Claude can then narrow the read in two ways. `depth` limits how deep the tree goes, with a minimum of 1 and a default of 15. `ref` restricts the read to one element's subtree, such as a single department's list.

```json
{ "depth": 4 }
```

The API doesn't apply the cap or check `depth`; both are the executor's responsibility.